A `user.interrupt` event in Claude Managed Agents (beta) can stop a running consultation with the advisor model in two ways. Sent with the advisor thread's `session_thread_id`, it abandons only that consultation. Sent at the session level, it terminates the advisor thread with no advice delivered. A consultation that is interrupted or fails never fails the agent's turn: the agent continues after a generic notice that the consultation failed. Advisors are not available on Amazon Bedrock.